# Billing a customer through Linked billing: how the Claude Messages API reports failures

A request to the Claude Messages API (`POST /v1/messages`) can name a user profile in the `anthropic-user-profile-id` header, which attributes the request to a party other than your own organization. When that request is meant to be billed to a customer, five error codes describe what can go wrong. Each one appears in the response body as `error.details.error_code`.

The first is about the shape of the request. Some organizations may only send requests that are billed to a customer through Linked billing. If such an organization sends a request that bills no user profile, or bills a profile linked to the organization itself, the API answers with HTTP 403 and `linked_billing_required`. Setting `billing_policy.bill_to` to `"user_profile"` and putting the customer's profile in the `anthropic-user-profile-id` header resolves it.

Two further HTTP 403 codes concern the profile. With `user_profile_billing_not_authorized`, either the customer behind the profile has not authorized the caller to bill them, or the authorization used by the request's credential has ended, and the response leaves open which. With `user_profile_not_billable`, the profile cannot be billed; no narrower code and no reason accompany it.

The remaining two codes use HTTP 402 and point at the organization linked to the user profile. `linked_organization_billing_unavailable` says that Anthropic cannot bill that organization at the moment because of something in that organization's own account, and the reason is not disclosed. `linked_organization_spend_limit_reached` covers two cases without distinguishing them: the linked organization hit a spend limit that it set, or it does not have enough credit for the request.